An admin at an insurance brokerage built a custom role that gives support agents chat but keeps code running and the combined chat-and-Cowork experience off. An email to the organization's admins now names a deprecation date for the separate chat and Cowork experience, and he wonders whether the role will still hold.

It won't in that form. In a Claude Enterprise organization that has such a date, Cowork, Cowork in the cloud, and Chat and Cowork unified stop being separate role capabilities after it. Custom role members who have Chat in any of their roles will then have unified Claude, including its agentic capabilities. This holds even if Chat and Cowork unified or Code execution and file creation was turned off. Since his support agents have Chat, they will have unified Claude after the date in that email.